# Postmortem exercise: the changelog summarizer that found nothing to read

This fictional incident concerns Claude Managed Agents (beta) and the Anthropic Python SDK.

**Background.** A developer began from the quickstart, whose agent writes a short Python script. That task never touches the web, and an agent should hold only the tools it needs, so the quickstart's `tools` value disables two of them:

```python
tools=[
    {
        "type": "agent_toolset_20260401",
        "configs": [
            {"name": "web_search", "enabled": False},
            {"name": "web_fetch", "enabled": False},
        ],
    },
]
```

The single `agent_toolset_20260401` entry supplies the prebuilt tools (bash, file operations, web search, and more), and each `configs` object adjusts one of them through `name` and `enabled`.

**The change.** The new job was to read public changelog pages. The developer stopped disabling the two web tools on the agent but kept the quickstart's environment, the definition of the sandbox, created by `client.beta.environments.create` with this `config`:

```python
config={
    "type": "cloud",
    "networking": {"type": "limited", "allow_package_managers": True},
}
```

**What went wrong.** Web fetch returned no pages, and web search returned no results.

**Cause.** The developer reasoned that tools running outside the sandbox ignore the sandbox's network rules. Under `limited` networking, however, the `allowed_hosts` list governs web search and web fetch too, and this config lists no hosts. The `allow_package_managers` flag lets sandbox code reach public package registries and code hosts; it did not help the web tools.

**Resolution.** The hosts that the agent needed were added to `allowed_hosts`.

**Follow-up actions.**

1. Review the agent's tool settings and the environment's host list together whenever a task starts using the web.
2. Leave `web_search` and `web_fetch` at `"enabled": False` on the team's agents whose tasks stay off the web.